# Anthropic-provided tools on the Claude API: who runs what

A request to the Claude API lists the tools Claude may call in its `tools` array. That array holds tools you define yourself, and it also holds tools that Anthropic provides, each selected by a `type` string. The provided tools fall into two groups according to where execution happens.

**Server tools** run on Anthropic's infrastructure. Four of them work without any beta header:

- Web search: `web_search_20260318`, `web_search_20260209`, `web_search_20250305`
- Web fetch: `web_fetch_20260318`, `web_fetch_20260309`, `web_fetch_20260209`, `web_fetch_20250910`
- Code execution: `code_execution_20260521`, `code_execution_20260120`, `code_execution_20250825`
- Tool search: `tool_search_tool_regex_20251119`, `tool_search_tool_bm25_20251119`

Two more server tools depend on a beta header. The advisor tool has the type `advisor_20260301` and needs `advisor-tool-2026-03-01`. The MCP connector has the type `mcp_toolset`, which contains no date because its version travels in the `anthropic-beta` header. Send one value that your platform accepts: `mcp-client-2026-11-21`, `mcp-client-2026-09-15` or `mcp-client-2025-11-20`.

**Client tools** split the work differently. Anthropic defines the schema, and your application performs the execution. These client tool types need no beta header:

| Tool | `type` |
| --- | --- |
| Memory | `memory_20250818` |
| Bash | `bash_20250124` |
| Text editor | `text_editor_20250728`, `text_editor_20250124` |
| Computer use | `computer_toolset_20260801` |
| Browser use | `browser_toolset_20260801` |
| Wait | `wait_20261101` |

The wait tool belongs to the async tools feature. A single `tools` array is where server tools, client tools and user-defined tools all appear.